`AnthropicInferenceAccess` stops short of these write permissions on Claude Platform on AWS. A principal with only this AWS managed policy lacks:

- File creation and deletion
- Skill management
- User profile management
- Workspace mutation
- Encryption key management
- Telemetry destination management

Claude Managed Agents writes are excluded as well. The policy grants no create, update, archive, delete, process or rotate action on those resources, even though it runs synchronous and batch inference and includes the `Get*` and `List*` read wildcards.